Loading several Claude Code plugins from one parent folder became possible in release 2.1.265. Each plugin sits in a child folder, and every child that has a manifest loads. Adding a child folder, or removing one, during a running session is noticed by Claude Code. The flag that accepts the parent folder is `--plugin-dir`.